# Worked example: one Claude Code plugin from install to uninstall

Suppose a plugin named `linter` is listed in a git marketplace named `team-tools`. Its root contains `package.json`, `npm-shrinkwrap.json`, and `package-lock.json`.

**Install.**

```shell
claude plugin install linter@team-tools --scope user
```

Claude Code creates a cached version directory for the plugin. Because the root has both a `package.json` and a supported lockfile, it installs the declared packages there so that the plugin's hooks and MCP servers can load them. This step can't be turned off by a setting or an environment variable.

**Lockfile choice.** Claude Code checks for `bun.lock`, then `npm-shrinkwrap.json`, then `package-lock.json`, and stops at the first match. Here `npm-shrinkwrap.json` wins and npm runs. Had `bun.lock` been present, Bun would run.

**A native dependency.** One package compiles a native module in `postinstall`. The install uses `--ignore-scripts`, so `preinstall`, `install`, and `postinstall` never run, and the package downloads without compiling. If `linter` came from an npm source, its own install scripts would likewise not run while Claude Code fetched it.

**Update.** A new version gets a new directory and a fresh dependency install. Claude Code writes an `.orphaned_at` marker into the previous directory. A background cleanup deletes that directory once the marker is at least 14 days old, skipping it if it sees a session on the same machine still using that version.

**A new machine.** If the plugin is enabled but not yet cached at session start, creating the cached directory triggers the same dependency install.

**Uninstall.** The version directory is marked `.orphaned_at`. If `linter` was the last plugin, `installed_plugins.json` records no installs and the sweep doesn't run, so orphaned directories stay until another plugin is installed.